A storm-alert service is folding its Python agent glue into an existing Go binary, and the developer would like a short list of rewrite rules instead of looking up each call. Claude Managed Agents (beta) names map across regularly: `client.beta.*` becomes `client.Beta.*`, names are capitalized, and three verbs change, `create` to `New`, `retrieve` to `Get` and `stream` to `StreamEvents`.

| Python / TypeScript | Go |
| --- | --- |
| `client.beta.vaults.credentials.create` | `client.Beta.Vaults.Credentials.New` |
| `client.beta.environments.retrieve` | `client.Beta.Environments.Get` |
| `client.beta.sessions.threads.events.stream` | `client.Beta.Sessions.Threads.Events.StreamEvents` |
| `client.beta.sessions.resources.add` | `client.Beta.Sessions.Resources.Add` |

Underscored names close up, so `memory_stores` turns into `MemoryStores`. The Go methods for deployments and deployment runs are not yet documented, so those names should be checked in the SDK repository and not guessed from the rules.